**My Python script seems to ignore the admin token**

*I exported an `org:admin` token for EFS storage setup, yet the Python SDK doesn't appear to use it. My profile also exports an API key for other projects.*

That API key is the likely cause. If `ANTHROPIC_API_KEY` and `ANTHROPIC_AUTH_TOKEN` both have values, the Python SDK sends the API key. The `ant` CLI and other Anthropic SDKs, such as TypeScript, C#, and Go, do the same. Admin API requests for customer-owned storage in Enterprise Frontier Safeguards (EFS, in beta) require the `org:admin` access token, from an account with the admin role, so clear the key:

```bash
unset ANTHROPIC_API_KEY
export ANTHROPIC_AUTH_TOKEN="<your org:admin access token>"
```

The token is short-lived; replace it if a request returns 401.